Async tools, part of Claude Managed Agents (beta header `managed-agents-2026-04-01`), work alongside permission policies, session budgets, subagents, advisors, workflow runs, defined outcomes, MCP servers, web fetch, scheduled deployments and OpenTelemetry spans, most with rules of their own. Two more features are supported with a condition attached. Self-hosted sandboxes need their worker updated first. Session webhooks function, but a call might get no webhook.